# Worked Example: Reading a Per-Round Table

A team ran three rounds of eval hill-climbing on a Claude-powered summarizer, changing the app after each run of a fixed eval. Train cases were read during iteration, and test cases were held out. Latency was the guardrail, a metric tracked while quality was the goal. The figures are illustrative, and an asterisk flags a delta against baseline that clears noise.

| Round | Change | Train | Test | Latency vs baseline |
|---|---|---|---|---|
| 0 | baseline | 0.60 | 0.58 | 1.00x |
| 1 | clarified `summarize` tool description | 0.72* | 0.70* | (1.01x) |
| 2 | added length rule | 0.80* | 0.69* | (1.02x) |
| 3 | added examples | 0.88* | 0.68* | 1.30x* |

The columns follow the standard layout: round, one-line change, both scores, and guardrails with baseline ratios. Parentheses stand in for greying out movement that noise could explain.

Train climbs every round while test stalls after round 1. That side-by-side pattern is the generalization-gap trajectory, and a divergence like this one must be named outright in the final report.

Round 1 won on test, so the headline is 0.58 to 0.70, each with a confidence interval, and a delta of 0.12. The 0.88 on train cannot be the claim.

Before publishing, the team examined its zero scores and found mixed causes. The report therefore counts refusals, timeouts, and harness or serving errors apart from true capability misses, a breakdown one rate would conceal.

The summarizer will also serve a second model. The team re-ran the round 1 version once there and reported each model's numbers, since a win on one model is not assumed to transfer.